Which programming languages let an Anthropic SDK drive Claude's agentic tool-use loop automatically? The answer covers Ruby, PHP, Java, Go, C#, TypeScript, and Python, seven SDKs in total. In each one, the component that runs called tools, handles the request/response cycle, and tracks conversation state is named the tool runner. It remains a beta feature.